**How to collect the values for starting a Zoom meeting as host on Android**

These steps follow the Android Meeting SDK environment variables reference in the Zoom plugin, the partner-built Claude plugin for Zoom integrations in Anthropic's knowledge-work-plugins repository. The values come from different places, so each is gathered separately.

1. **Get the app credentials.** Go to Zoom Marketplace -> Meeting SDK app -> App Credentials. That location holds two required values: the SDK signing identity, stored as `ZOOM_SDK_KEY`, and the server-side signing secret, stored as `ZOOM_SDK_SECRET`.

2. **Identify the meeting.** Set `ZOOM_MEETING_NUMBER` to the meeting identifier. The reference lists three places to find it: the Zoom invite, the web portal and the Meetings API. This value is needed whether the app joins a meeting or starts one.

3. **Obtain host authorization.** Use the Zoom REST API token flow to get the host authorization token, and supply it as `ZOOM_ZAK`. The reference requires it for a host start.

4. **Decide where signing happens.** Produce the Meeting SDK signature on a server, because the reference permits server-side generation only. The Android client should consume short-lived tokens and should not hold secrets such as `ZOOM_SDK_SECRET`.

Two further variables complete the set for a host start. `ZOOM_ROLE` is required and takes the value `1` for a host, and `ZOOM_MEETING_PASSWORD`, the passcode, is required only conditionally.